While preparing for a board meeting, a corporate secretary learns that one subsidiary registered to do business in another state last year and nobody wrote it down. He wonders whether the deadlines Claude listed for that subsidiary still hold.

They may not. The entity-compliance tracker in the corporate-legal plugin, from Anthropic's anthropics/claude-for-legal repository, computes deadlines against the state or country of formation or qualification recorded for each entity, and filing rules, due-date mechanics and fees vary materially by jurisdiction. When an entity's actual footprint differs from what is in `~/.claude/plugins/config/claude-for-legal/corporate-legal/CLAUDE.md`, the output may not apply as written. The skill names four such gaps: undisclosed foreign qualification, dissolved entities, jurisdictional re-domestication, and international filings managed by a local agent. His case is the first, and the skill says to confirm with the registered agent or local counsel for that jurisdiction.